Before choosing fallback models for Claude requests that use fast mode, check whether each model offers fast mode. When the SDK resends a refused request, it leaves the fast mode setting in place, and a model that lacks the feature can fail on that attempt. The setting is `speed: "fast"`, and taking it out is the fix. This carryover is a property of client-side fallback, the beta refusal retry middleware that the Claude SDKs provide for the Messages API.